Enterprise Frontier Safeguards (EFS) for platforms is a beta offering for companies that serve Claude to their own customers. With it, such a company can give its eligible customers access to the models that EFS supports, while the customers' safety data is kept in a storage bucket held by either the company or the customer. The feature speaks to two questions that a customer's security team may raise before adopting Claude's most capable models in a product: where the safety data is stored, and who reviews it.